**Q: We run Claude Haiku 4.5 on both Google Cloud and Microsoft Foundry. Which IDs do I put in each environment?**

Microsoft Foundry is the simple one: the Claude Haiku 4.5 model ID there is `claude-haiku-4-5`. Google Cloud depends on who manages the offering you use.

| Platform | Claude Haiku 4.5 model ID |
| :-- | :-- |
| Claude Models on Google Cloud (Google managed) | `claude-haiku-4-5@20251001` |
| Claude Models on Google Cloud (Anthropic managed) | `claude-haiku-4-5-20251001` |
| Microsoft Foundry | `claude-haiku-4-5` |

The two Google Cloud strings differ by a single character. The Google managed offering joins the date with `@`, while the Anthropic managed offering joins it with a hyphen, so confirm which one your project is on.